**I keep going round and round with Claude Code: it writes something, I find a bug, I ask for a fix. Any way to cut down those rounds?**

Give Claude something to check its work against. Such verification targets can be test cases you include, screenshots you paste in, or the expected output defined in your prompt. When Claude is able to verify its own work, it catches problems before you have to come back and request a fix.

Testing incrementally helps too. Have one file written, test it, and only then continue to the next piece, so that issues surface early. Both habits help avoid wasted tokens on longer or more complex work.